**Q: I maintain an older MCP integration that still uses logging and sampling. On protocol 2026-07-28, which error applies when those get bad input?**

`InvalidParamsError`, the JSON-RPC error with code `-32602` for invalid or malformed method parameters, still covers both features in Model Context Protocol (MCP) version 2026-07-28. For logging, it is returned when the log level is invalid. For sampling, it is returned when a tool result is missing or when tool results are mixed with other content.

Both logging and sampling are marked deprecated in this version. The valid `LoggingLevel` values are `"debug"`, `"info"`, `"notice"`, `"warning"`, `"error"`, `"critical"`, `"alert"` and `"emergency"`. That type was deprecated as of 2026-07-28 (SEP-2577) and remains in the specification for at least twelve months.